Before tidying up after setup, consider what a future repair of Anthropic's access would require. For customer-owned Amazon S3 storage in the Enterprise Frontier Safeguards (EFS) beta, roles built with your own tooling must return with identical names, plus the trust policies and permissions in the file from the **Connect storage** dialog. Without that file, ask your Anthropic account team. Terraform setups depend on the original folder, where you repeat the apply command from the Terraform file's header with unchanged region and values. If the folder is gone, reach the account team immediately.